Claude Tag is @Claude living in a team's Slack channels, where people address it by mentioning @Claude in a message. It is available on Claude Team and Enterprise plans. Anthropic's On-Call Kit, a reference implementation in the GitHub repository anthropics/oncall-kit that puts Claude in a team's incident channel, includes a guide called TAG-SETUP.md for getting Claude Tag ready.